**Q: Does Claude's memory start on or off for members of a Team or Enterprise organization?**

The organization's creation date decides it. If it was created on or after October 31, 2026 (Pacific Time), memory starts on for each member, unless that member previously turned it off with the same account. Members can turn it off at any time. In organizations created earlier, memory is off for each member until they turn it on.

An organization upgraded from another plan is judged by when it was first created, not by the upgrade date. Memory doesn't start on in HIPAA-enabled organizations, organizations on Claude's government platforms, or Claude for Teachers organizations. Members can check their own setting in Settings > Your Claude.